No list or registry shows which homes are also workplaces for nannies, house cleaners, and home care workers, and only the worker and the boss know the work is happening there. That invisibility defines both the workforce and the challenge of organizing it and improving its working conditions, according to the head of the National Domestic Workers Alliance. She gave it as the reason technology has been so powerful a tool for her organization. The argument comes from Ai-jen Poo, the alliance's Co-founder and President.